**Q: I'm new to Claude Code. Our API team has step-by-step procedures that mean nothing to the frontend people. Where should those go so they aren't always in context?**

Write them as per-directory skills. A skill placed in one area's directory gives Claude procedures specific to that area, and it loads only when relevant. In a monorepo, each package can have its own skills folder next to its code:

```text
packages/
  api/
    CLAUDE.md
    .claude/skills/
    src/
  web/
    CLAUDE.md
    .claude/skills/
    src/
```

The API procedures go in `packages/api/.claude/skills/` and the frontend ones in `packages/web/.claude/skills/`. In a large repository that isn't a monorepo, use a subsystem directory such as `src/backend/` or `lib/core/`. The skills work alongside each directory's CLAUDE.md file, which holds that area's conventions.